**The advisor tool's capability rule at the Claude Fable 5.2 level**

The advisor tool (beta) lets one model, the executor, consult a second model, the advisor, under one rule: the advisor has to be at least as capable as the executor. When the executor is Claude Fable 5.2 or Claude Mythos 5.2, exactly two models satisfy that rule, `claude-fable-5-2` and `claude-mythos-5-2`. Naming anything else as the advisor makes the Messages API respond with a 400 `invalid_request_error`. The previous generation gets no exemption: Claude Fable 5.1 and Claude Mythos 5.1 are both rejected.